**How can I see when someone actually accepts an invite to our organization? Sent invites don't tell me who joined.**

Use the `org_user_invite_accepted` activity type in the Compliance API. It's recorded when an organization user invite is accepted, and `GET /v1/compliance/activities` returns it like any other activity. Filter for it with `activity_types[]`:

```
GET /v1/compliance/activities?activity_types[]=org_user_invite_accepted
```

The optional, nullable `invite_id` field holds the tagged ID of the invite that was accepted. Results are paginated, and a page may contain fewer than `limit` activities while `has_more` is `true`, so stop only once `has_more` is `false`.